A mining equipment supplier's "parts lookup" command contains no literal shell line. It only drops the user's argument into a template, so its author is surprised that the version isn't rated as contained.

The Plugins API (Claude Enterprise only) sets `reach` to `privileged` for a non-`remote` version when a skill or command holds shell-command syntax below its frontmatter. Text that an argument or a plugin option can turn into such a command counts as well, which fits this template. The rating reflects timing and place: Claude Code can run that kind of command before it sends the text to Claude, and it runs wherever the member's session runs, possibly the member's own computer. A reviewer can download the files from `GET /v1/organizations/plugins/{plugin_id}/versions/{version}/content` to inspect the text.